**Retiring an MCP interest group**

An interest group in the Model Context Protocol (MCP) project identifies and discusses a problem, and it continues for as long as its topic is relevant. It can still be brought to an end. Core Maintainers or Lead Maintainers may retire an interest group that is no longer active or no longer needed.